**Q: An effort-only system message has empty content, so it doesn't matter what sits beside it, right? I want one right next to a system message containing new instructions.**

What sits beside it does matter. In the Claude API's per-message effort beta, when the effort `system` message is next to a `system` message that has content, both messages must follow the placement rules for mid-conversation system messages. The empty `content` doesn't exempt the effort message in that arrangement.

This is the kind of pair in question:

```json
{"role": "system", "content": "Answer in one paragraph from now on."},
{"role": "system", "content": [], "output_config": {"effort": "low"}}
```

Check the position of both messages against those placement rules. The request also needs the `mid-conversation-output-config-2026-07-01` beta header.